**Q: After `claude plugin install`, Claude Code warned it ignores my whole settings file. Steps to clear it?**

The warning `does not load (...), so Claude Code ignores the whole file` tells you what's wrong inside its parentheses, for example `its "permissions" is not valid`. Open the settings file at the path in the warning and correct that error. Then check whether the change from your plugin command is still in the file. If it's missing, run the same command again; if it's there, no rerun is required.

One exception applies: if a newer Claude Code wrote the file, update Claude Code instead, which you can do with `claude update`. These steps apply equally when the warning follows `claude plugin enable`, `claude plugin disable`, or `claude plugin marketplace add`.